**Which number drives the runtime charge on a Managed Agents session? Is it the time from creation until I stop using it?**

It is narrower than that. For Claude Managed Agents (beta), runtime cost is priced on `active_seconds` inside the session's `usage` object:

```json
{
  "usage": {
    "active_seconds": 342.5
  }
}
```

The value accumulates only while the session has at least one thread running, so a stretch with no running thread adds nothing. Concurrent threads don't multiply it either, because overlapping activity is counted once. If three threads all work through the same 30 seconds, `usage.active_seconds` grows by 30. In the snippet above, runtime is priced on 342.5 seconds.